An economic development officer in Europe wants fundraising news on regional companies, while a colleague wants coverage of a narrow specialty that no standard list includes. The S&P Global plugin's funding-digest skill, in the anthropics/financial-services repository, addresses both in the notes to its sector seed reference, `sector-seeds.md`, which lists seeds, the starter companies for each sector.

The seed lists skew toward US-based companies. When filtering by geography, such as Europe or Asia, the competitor expansion step, which widens the list with `get_competitors_from_identifiers`, is especially important. For niche sub-sectors that the lists don't cover, the skill tells Claude to ask the user for 2–3 example companies to use as seeds. The colleague should therefore expect to be asked for two or three names from the specialty.